Diego adds a block to `gateway.yaml` so that he can load test his Claude apps gateway without calling a model provider. Two of his three replicas come up, and the third refuses to start. That replica still runs an older build.

The `load_test_mode` block requires Claude Code v2.1.282 or later on the gateway server. An earlier gateway doesn't skip the key. It refuses to start when it finds it.

The order of steps matters in both directions. Going forward, Diego upgrades every replica first and adds the block afterward. Going back, he removes the block from the file before he rolls back to an earlier version. Setting `enabled: false` turns the mode off but leaves the key in the file, so a rollback needs the block removed. He should run the mode only on a deployment that developers don't use, since every request receives a canned reply.